The increase-request review flow of the Spend Limits API, available to Claude Enterprise organizations only, can run as a scheduled job. An increase request is a member's request for a higher spend limit. On each run the job lists the requests that are pending, evaluates them against the organization's approval policy, and resolves each by approving or denying it. One example policy approves automatically when the member's current `amount` (their effective cap) is under a threshold and sends larger caps to a person for manual review.